**New to this. I want a list of the invitations to our organization that nobody has accepted, both the ones still waiting and the ones that ran out. How would I ask the Claude API for that?**

Use the `statuses[]` query parameter on the List Invites endpoint (`GET /v1/organizations/invites`). It filters by invite status and takes three possible values: `"accepted"`, `"expired"` and `"pending"`. You can give the parameter more than once, and the values are OR'ed together, meaning an invite appears if its status matches any of them.

For your case, send `pending` and `expired` together:

```bash
curl -g "https://api.anthropic.com/v1/organizations/invites?statuses[]=pending&statuses[]=expired" \
    -H 'anthropic-version: 2026-10-21' \
    -H "Authorization: Bearer $ANTHROPIC_API_KEY"
```

Invites with the `accepted` status are left out of that response.